# Where deal-team-summary sits in a deal: a sequence

In the corporate-legal plugin from Anthropic's anthropics/claude-for-legal repository, the `deal-team-summary` skill is a middle step in M&A diligence work. The sequence below shows what comes before it, what it does, and what follows.

**First, extraction.** The `diligence-issue-extraction` skill produces findings, which accumulate over the course of diligence. This is the first of the skill's two handoffs: `deal-team-summary` reads those accumulated findings.

**Second, loading context.** Before drafting, the skill tells Claude to gather three things. From `~/.claude/plugins/config/claude-for-legal/corporate-legal/CLAUDE.md` it takes the deal team briefing settings: cadence, format and what the business reads. From `deals/[code]/deal-context.md` in the same corporate-legal config directory it takes the deal lead and timeline. The current extraction findings are the third input.

**Third, the brief.** Claude drafts a summary for the chosen audience, including a list of decisions needed.

**Fourth, the decision tree.** The output is to end with a next-steps decision tree, following the `## Outputs` section of CLAUDE.md. Five default branches exist: draft the X, escalate, get more facts, watch and wait, and something else. They are a starting point rather than a lock-in, and Claude is told to fit the options to the brief it has just written. The lawyer picks the branch.

**Fifth, closing.** The second handoff runs downstream. Any "decision needed" item that resolves into a closing condition goes to the `closing-checklist` skill and onto its checklist.